Going from nothing set up to a working session with Anthropic's terminal coding agent takes an installation, a sign-in, and one shipped change, in that order. Claude Academy groups these steps under the heading "Your first day" for Claude Code and points new users to the guide on code.claude.com.